**Q: Rank the platforms by model coverage for task budgets. Numbers, please.**

From widest to narrowest, for task budgets (beta) on the Messages API:

| Platform | Models listed |
| --- | --- |
| Claude API | 15 |
| Claude Models on Google Cloud (Anthropic managed and Google managed) | 14 |
| Microsoft Foundry (hosted on Anthropic) | 14 |
| Claude Platform on AWS | 11 |
| Microsoft Foundry (hosted on Azure) | 6 |

Dropping Claude Mythos Preview takes 15 to 14. Dropping Claude Mythos 5.2, Mythos 5.1 and Mythos 5 takes 14 to 11 on AWS. The six on Foundry hosted on Azure are Claude Opus 5.5, Opus 5, Opus 4.8, Sonnet 5.6, Sonnet 5.5 and Haiku 5.5. A task budget is an advisory token allowance for an agentic loop and needs the `task-budgets-2026-03-13` header.